One of Dele's commands fails in the Windows sandbox, and he searches for a setting that would run it with the sandbox account's normal rights, or an automatic fallback that tries again with fewer limits.

Anthropic Sandbox Runtime (srt) has neither in its alpha Windows support. The library always passes `--write-restricted-token` to `srt-win exec`, the helper call that launches the command under a token that limits where it can write. No setting runs a sandboxed command under the sandbox account's ordinary token. If the token cannot be created, or a command fails under it, the failure is reported and nothing retries under another token.

The `srt-win` helper itself still accepts a call without the flag. It refuses such a call while a kept grant (a write grant left on an `allowWrite` root between sessions) exists, or when the absence of one cannot be established.